Riverside is an end-to-end platform for creating videos and podcasts. It has a listing in the Claude marketplace as a connector, a link between Claude and the user's Riverside content. The listing summarizes the connector in one line: "Prep, edit, clip, and publish your videos and podcasts." An "Add to Claude" link on the listing page is how a user adds it.